**Q: I got "does not support tool types" but I'm not doing computer use at all. Wrong error? And how do I find what's allowed?**

The error is correct. The Claude API uses that 400 `invalid_request_error` for any Anthropic-defined tool type that the requested model doesn't support, and computer use is only one case. Here is how it begins when Claude Opus 5.5 on the Claude API receives an unsupported computer use version:

```text
'claude-opus-5-5' does not support tool types: computer_20251124.
```

Read the message to the end. After the words `Did you mean one of`, it lists the tool types that are accepted. Log the full error text, compare that list with the type in your request, and send one that appears there.